**Worked example: an online seller uses AnythingMCP with Claude**

Consider a seller who lists goods on Etsy and ships parcels with DHL. The seller wants Claude to answer questions about the shop and finds AnythingMCP in the Claude marketplace.

The first step is to check the catalog. Etsy is one of AnythingMCP's e-commerce and marketplace connectors, alongside WooCommerce, Magento, Amazon Seller Central, eBay, Kaufland, Vinted and Mercado Libre. DHL belongs to the shipping group, which also holds DPD, GLS, Sendcloud and Shipcloud. Both of the seller's systems are therefore available ready-made.

Next comes sign-in. At that point the seller chooses exactly which MCP servers Claude may reach, an MCP (Model Context Protocol) server being what offers tools to Claude. The choice is not fixed: it can be changed or revoked at any time, and no reconnect is needed.

Then the seller asks a question. One of the prompts that the AnythingMCP listing suggests fits this shop word for word: "Which Etsy listings sold last week?" The listing's other suggestions cover different work:

- "Is DE811569869 a valid EU VAT number?"
- "Show my open weclapp quotations older than two weeks."
- "What is the 10-year Bund yield today?"
- "Any active civil-protection warnings in Germany right now?"

Should the seller later decide that Claude no longer needs one of the servers, that access can be revoked without reconnecting AnythingMCP.